**Why does Cowork ask again every time I open this spreadsheet?**

*I already allowed opening my `.xls` file once. Cowork prompts me on every single open, while other files only asked the first time. Is my permission not being saved?*

Nothing is broken. Cowork asks for your permission each time you open a Microsoft Office or OpenDocument file that can contain macros. Examples are `.docm`, `.xls`, and `.odt` files. Allowing it once doesn't cover the next open.

Other files follow a lighter rule: Cowork asks at most once per task, the first time you open the file in another app. That explains the difference you see between the `.xls` file and the rest.